Tomás administers Claude for a logistics company. A colleague can't recall whether she turned off remembering for the account advisor last week or only meant to, and she asks him to find out.

He can query the Compliance API activity feed with `GET /v1/compliance/activities` and read the `claude_user_settings_updated` activities, which record changes to personal settings. Inside the `updates` array, an entry of type `account_advisor_memory_enabled` shows that the user changed their own setting that turns the account advisor's memory on or off. The change concerns the organization named in the event.

```json
{
  "type": "account_advisor_memory_enabled",
  "previous_value": true,
  "current_value": false
}
```

An entry like this one shows the switch going from on to off. Both `current_value` and `previous_value` are optional and may be a boolean or null, so Tomás should be ready for an entry where one is absent.